**Q: Am I right that the Atlassian MCP plugin for Claude Code sticks to the access I already have in Jira and Confluence? And how does it authenticate?**

Yes, that is right. The Claude marketplace listing for Atlassian MCP states that the integration respects your existing Jira and Confluence permissions, so the permissions you already hold in those two products still apply when you work through Claude Code. For authentication, the plugin uses OAuth 2.1. You connect your Atlassian Cloud account first, and after that you can search content, create issues and pages, and run workflows with natural language commands.